A developer customizing her firm's copy of the regulatory-legal plugin from Anthropic's claude-for-legal repository wants to add a field to the file that records decisions about filing comments on proposed rules. She needs to know what else must change.

That file is `~/.claude/plugins/config/claude-for-legal/regulatory-legal/comment-tracker.yaml`, a sibling of `gap-tracker.yaml`. The comments skill owns it. Two skills write to it: reg-feed-watcher, which logs NPRMs (notices of proposed rulemaking) automatically, and the comments skill, which tracks comment decisions that a user initiates. The gap-surfacer skill neither reads nor cross-references the file. The instruction for anyone modifying the comment-tracker schema is to update both actual consumers, so her edits belong in reg-feed-watcher and the comments skill rather than in gap-surfacer.